Stripe engineers reported higher satisfaction with their tooling after the company rolled out AI coding assistants, Claude Code among them, according to Anthropic's customer case study. Scott MacVicar, who leads developer infrastructure at Stripe, said: "Sentiment's up. People like it. The vibes are good." One caveat applies: at the time, the team had not isolated metrics attributable to any single AI assistant.